**`--cloud` alongside `--environment`**

When `--cloud` appears in the same Claude Code command as `--environment`, the flag that creates a cloud session on a self-hosted environment, its handling depends on the value it carries:

- With a session ID or URL, it is rejected.
- With a description, it is rejected in non-interactive runs. From a terminal, the description can serve as the task in place of a positional prompt.
- With no value, a bare `--cloud` is treated as absent.

`--environment` requires Claude Code v2.1.224 or later. Self-hosted environments are in public beta on Team and Enterprise plans.